Doppel, a platform that stops phishing and other social engineering attacks, ran a deep-pivoting test from October 5 to 14, 2026. Pivoting means following something unique to a threat actor, such as a phone number, a phishing kit or a dedicated server, to find related sites and infrastructure. The team gave Claude Opus and Claude Sonnet the same stream of alerts. Doppel found that an Opus run cost about twice as much as a Sonnet run but turned up about three times as many distinct domains, which made each domain Opus found about 30% cheaper.